**What does the control matrix from the sox-testing skill contain?**

In the first step of its workflow, the sox-testing skill (Finance & Accounting plugin, anthropics/knowledge-work-plugins) tells Claude to identify the key controls for the chosen control area and present them as a control matrix, a table with one row per control. The table has seven columns: control number, control description, type, frequency, key/non-key, risk and assertion.

Type is Manual, Automated or IT-Dependent. Frequency is Daily, Weekly, Monthly, Quarterly or Annual. Risk is rated High, Medium or Low. The assertion column draws on the skill's CEAVOP list: Completeness, Existence/Occurrence, Accuracy, Valuation, Obligations/Rights and Presentation/Disclosure.